**Five mistakes to avoid with EFS customer-owned storage on Google Cloud**

Enterprise Frontier Safeguards (EFS, in beta) can keep Sealed Safety Data in your own Google Cloud Storage bucket, built by a Terraform setup file from the Claude Console.

**1. Applying before allowing the accounts.** Organizations created on or after May 3, 2024 have domain-restricted sharing by default, which confines IAM grants to their own members. Until the required accounts (Anthropic's seven and your project's Cloud Storage service agent) are allowed, the apply halts with an error such as "One or more users named in the policy do not belong to a permitted customer."

**2. Treating forced access as permanent.** Removing `constraints/iam.allowedPolicyMemberDomains` from the project, applying, and restoring it works, but you repeat it for any later apply that adds or replaces a grant. The other option is to enforce `constraints/iam.managed.allowedPolicyMembers` on the project with your organization and the required accounts, then override the domains constraint.

**3. Confusing the two storage policies.** `constraints/storage.softDeletePolicySeconds` must allow 0, whereas `constraints/storage.retentionPolicySeconds` must not apply to the project.

**4. Swapping project number and project ID.** In the **Connect storage** dialog, the number goes with the new bucket name and the region (`us-east5` unless you select another). The ID comes later, under **Terraform**, when you download `customer-bucket-setup-gcs.tf` to an empty folder and run the two `terraform` commands that the dialog fills in with your values. Correcting the number, name or region after **Continue** means deleting the storage destination and connecting it again.

**5. Searching a Rust error's text for the code.** When the Admin API refuses a request, the other Anthropic SDKs include the whole response body in the error's text, where `error.details.error_code` appears. The Rust SDK's text omits the body, so call `error_code()` on the API error.